**We export Claude Code telemetry through OpenTelemetry. When a workflow launches a bunch of agents, how do I tell which telemetry belongs to which run?**

Use the two attributes that Claude Code 2.1.202 (July 6, 2026) added to telemetry emitted by workflow-spawned agents:

```
workflow.run_id
workflow.name
```

They were added so that a workflow run's activity can be reconstructed from OpenTelemetry (OTel) data. Group your records by `workflow.run_id` to collect the activity of one run, and use `workflow.name` to see which workflow it came from. The attributes were added specifically to telemetry from agents that a workflow spawned, so that is the data to filter on. If they are missing from your export, check with `claude --version` that the install is 2.1.202 or newer.